The phrase "restrictions apply to Covered Models" qualifies only one of the two data handling statuses for Claude's cross-conversation file storage. It is attached to zero data retention eligibility. HIPAA readiness is listed as plain "Eligible", and the Covered Models note does not appear beside it. Both entries belong to the memory tool on Claude Platform, which lets Claude keep files in a memory directory that the developer's application stores and manages.